Duplicate messages are a risk after an interrupt in the TypeScript Agent SDK. A pending user message that nobody cancels becomes part of the conversation even if no response follows, and resending it means Claude receives two copies. Before resending, check the message's UUID against the receipt that `interrupt()` resolves with on Claude Code v2.1.205 or later. The list to check is `still_queued` in `SDKControlInterruptResponse`.

```typescript
function resendWouldDuplicate(receipt: SDKControlInterruptResponse, uuid: string) {
  return receipt.still_queued.includes(uuid);
}
```